**My playground has a temperature slider that goes past 1. What happens across that range once the OpenAI SDK backend is Claude?**

The top end gets flattened. Claude's OpenAI SDK compatibility layer works with `temperature` from 0 to 1 inclusive, and it caps any larger value at 1, so 1.3 and 1.8 are both treated as 1.

What happens below 1 depends on which model is selected. Claude 4.7 and later models and Claude Mythos Preview return a 400 error for every `temperature` under 1. For those models, disable the slider and drop the field from the request. With an earlier model such as Claude Sonnet 4.6, values from 0 to 1 are in range, as long as the request doesn't also set `top_p`, which is a combination that returns a 400 error.